A webinar producer is setting up an AI-written event roundup and asks what to do about spreadsheet rows where the registration link is blank. Adam Ward's team at Anthropic ran into this in an early run of their weekly sales digest built with Claude Code. One event had no URL in the source sheet, and the digest went out with a plausible-looking address Claude had composed, which led nowhere. The team immediately wrote a hard rule into the prompt: never invent a URL. Under that rule, a link renders only if the address comes character for character from the source sheet. A later version went further and dropped linkless events from the briefing entirely. Ward explained in his August 24, 2026 article that the team realized events for which sellers can't register anyone are just noise.